When a user is about to send, serve, produce, file, share or send for signature a PDF, or several of them, the Omitly plugin for Claude offers a piece intended for that moment. It is called omitly-pre-send, and it applies to both local and attached PDFs, such as a data-subject access response. Omitly's Claude marketplace listing positions it as the final step before a PDF leaves the firm.